A design system that has moved from standalone Claude Design (claude.ai/design) to Claude leaves its original in the standalone version. That original is read-only for everyone. If a person kept editing it in the standalone version after the move, those changes did not carry over to Claude, and the person has to make them again in the Claude copy.